**The `/compact` command in Claude Code**

`/compact` replaces the conversation in a Claude Code session with a structured summary, and most startup content reloads automatically afterward.

```
/compact
```

In an illustrative example session, 22,225 tokens were in use before the command and 10,195 after it. The remaining tokens were the startup content, a 1,725-token conversation summary and the body of one invoked skill, `/commit-push`. Real numbers vary with CLAUDE.md size, MCP servers and file lengths.